# Decision guide: automatic or manual compaction in the Claude tool runner

Developers using the tool runner in the TypeScript or Ruby SDK with Claude API version `2026-10-21` can no longer choose client-side compaction, in which the SDK made an additional request to summarize the conversation. It was removed in favor of server-side compaction, where the API does the summarizing. The remaining choice is who decides when compaction happens.

**Use a token threshold when conversation size should decide.** Pass the `compact-2026-01-12` beta and a `compact_20260112` edit with the usual runner parameters. In TypeScript:

```typescript
const runner = client.beta.messages.toolRunner({
  // ...
  betas: ["compact-2026-01-12"],
  context_management: {
    edits: [{ type: "compact_20260112", trigger: { type: "input_tokens", value: 100_000 } }]
  }
});
```

Ruby takes the same structure with symbols, replacing the removed `compaction_control:` option, which from v1.74.0 raised an `ArgumentError` when passed:

```ruby
runner = client.beta.messages.tool_runner(
  # ...
  betas: ["compact-2026-01-12"],
  context_management: {
    edits: [{type: :compact_20260112, trigger: {type: :input_tokens, value: 100_000}}]
  }
)
```

Both examples trigger at 100,000 input tokens. Any value you choose must be 50,000 or more.

**Call the runner's method when your code should decide.** An application may know its own stopping points, such as the end of one phase of a job.

| SDK | Call on the runner |
|---|---|
| TypeScript | `runner.compactBeforeNextTurn()` |
| Ruby | `#compact_before_next_turn` |

**Look at the other options when the threshold alone is not enough.** Server-side compaction also offers `pause_after_compaction` and custom `instructions`.